An insurance adjuster sent a photo of a dented door to an agent, and the agent's summary ignored it. Luis, who supports the tool, opened the photo, found nothing wrong with it, and wondered what had happened.

The tool uses the Claude API's Managed Agents beta, so Luis lists the session's errors:

```
GET /v1/sessions/{session_id}/events?types[]=session.error
```

One `session.error` event has an error of type `media_rejected_error`. It means the agent went on without an image or document because a model request was rejected for a cause that has no error type of its own. The image or document itself may be fine, which fits what Luis saw.

The error object includes `event_id`, `content_index`, `message`, and `retry_status`. The first two point to the event and the content block involved, and either can be `null`. Luis reads `message` before telling the adjuster anything about the photo.